`disableSkillShellExecution` is the Claude Code setting that stops `!` commands in skills. In a terminal or VS Code session, the `!` commands in the body of a skill synced from claude.ai can run under the usual permission checks unless this setting is turned on. Its reach is wider than synced skills: turning it on also stops `!` commands in your own skills and in plugins.